What can a command run by an agent reach on the network in self-hosted Claude Managed Agents? It can reach exactly what its worker can, the worker being the program that executes the agent's shell and file tools. That access is set by what you permit for the worker's sandbox, whether a container, a VM or something else. The server's destination list describes the server alone.